**Two checks before acting: managed settings edits and git**

An edit to the local copy of an organization's server-managed settings now needs Claude's file tools to ask first, just as edits to the user's own settings files do. A second check concerns git: workspace trust is examined before git runs, something `claude ultrareview` does and the `/ultrareview` command now does too. Both changes shipped in Claude Code version 2.1.314.